**Q: At what moment does a prefix get stored in Claude's prompt cache? I figured it was once the whole reply had finished.**

It happens earlier than that: the prefix is cached once the response starts. For a Claude API request with prompt caching enabled, the system first looks at the prompt prefix up to the cache breakpoint, which is the point set through `cache_control`. It checks whether that prefix is already cached from a recent query.

When a cached copy exists, the system uses it, which reduces processing time and cost. When none exists, the system processes the full prompt and then caches the prefix as the response starts, so that later requests with that same prefix can use the cached version.